# Worked Example: Specifying SSO with write-spec

The write-spec skill, part of the product-management plugin in Anthropic's anthropics/knowledge-work-plugins repository, turns an idea into a product requirements document (PRD). This example follows single sign-on (SSO) through three parts of that document.

**Input.** The request could arrive as a feature name ("SSO support") or as a problem statement ("Enterprise customers keep asking for centralized auth"). The skill would equally accept a user request like "Users want to export their data as CSV" or a vague idea like "We should do something about onboarding drop-off".

**Problem Statement.** The skill allows 2-3 sentences for the user problem. They should say who experiences it and how often, and what leaving it unsolved costs in user pain, business impact or competitive risk. The claims should rest on evidence: user research, support data, metrics or customer feedback.

**Goals.** Next come 3-5 specific, measurable outcomes, with user goals distinguished from business goals. Each must answer "How will we know this succeeded?" Because goals are outcomes and not outputs, building an SSO settings page would not qualify. The skill's own contrast is "reduce time to first value by 50%" versus "build onboarding wizard".

**User Stories.** The format is "As a [user type], I want [capability] so that [benefit]". One of the skill's examples reads: "As a team admin, I want to configure SSO for my organization so that my team members can log in with their corporate credentials". It names a specific user type, describes what that person wants to accomplish instead of how, and ends on the value delivered. Stories are grouped by persona, here team admin and team member, and ordered with the most important first. Edge cases belong in the set too: error states, empty states and boundary conditions.